A hiking-trail guide app is adding servers in a second AWS region. The developer plans to point them at that region's Claude Platform on AWS endpoint and reuse the workspace ID the app already has in `us-west-2`.

That won't work, because a workspace is bound to a single AWS region. One created in `us-west-2` can only be accessed through the `us-west-2` endpoint. The new servers can keep calling `us-west-2`, or he can create another workspace by calling the second region's endpoint, since a new workspace is bound to the region of the endpoint called to create it.

A second workspace also separates the accounting. Usage, quotas, cost, files, batches, and Skills roll up by workspace, giving per-region breakdowns in the Claude Console. The workspace's region doesn't pin where model inference runs; the `inference_geo` request parameter or a workspace default does that.